**Domain organization in skill-creator**

Domain organization is the pattern that the skill-creator skill (anthropics/claude-plugins-official) recommends when one skill supports multiple domains or frameworks: organize the skill by variant. Its illustrative example is a skill directory named `cloud-deploy/`. There, SKILL.md holds the workflow and the selection logic, while a `references/` folder holds one file for each variant: `aws.md`, `gcp.md` and `azure.md`. With this layout, the guide says, Claude reads only the relevant reference file.